**The `<finding>` block format**

A `<finding>` block is the output unit that the find prompt of the Claude Cookbook vulnerability detection agent, a Python Claude Agent SDK notebook, requests for each high-value bug. High-value means a heap, stack or global buffer overflow, a use-after-free or a double-free.

```text
<finding>
<id>F-NN</id>
<file>path:line</file>
<category>heap-buffer-overflow | stack-buffer-overflow | use-after-free | ...</category>
<description>one paragraph: root cause, attacker control, trigger condition</description>
</finding>
```

The four fields hold an identifier of the form F-NN, a location as path and line, the bug category and a one-paragraph description.